**Q: I've installed the gems for the Ruby MCP chatbot tutorial and now have an empty `client.rb`. What does the skeleton look like?**

In the Ruby Model Context Protocol (MCP) client tutorial, the file opens with four requires and then defines a class named `MCPClient`:

```ruby
require "anthropic"
require "dotenv/load"
require "json"
require "mcp"

class MCPClient
  def initialize
    @mcp_client = nil
    @transport = nil
    @anthropic_client = nil
  end

  # methods will go here
end
```

Note that the dotenv line is `require "dotenv/load"`, with the `/load` suffix. The constructor only sets three instance variables, `@mcp_client`, `@transport` and `@anthropic_client`, to `nil`. No connection is made at this point; `@transport` and `@mcp_client` get their values later, in the method that connects to an MCP server.